**Added `"sidebar"` to my MCP App's display modes. Now the view won't start in Claude. Why?**

`sidebar` isn't a value that the MCP Apps SDK defines. If a view, meaning a rendered instance of your MCP App's UI, lists an undefined value in `availableDisplayModes`, the view doesn't start.

The mode you want is `fullscreen`. Claude reports `fullscreen` both for a view in the side panel next to the conversation and for a view that is full screen, and it reports `inline` for a view in the conversation. Remove `sidebar` from the second argument of the `App` constructor, and list both modes if the view works in both:

```ts
{ availableDisplayModes: ["inline", "fullscreen"] }
```